Forty words is the minimum length that Anthropic's directory sets for one file in a submitted Claude plugin, and text inside code blocks doesn't count toward it. A file with 30 words of prose and a long code block would fall short. The file under this rule is `README.md`, which the developer creates in the plugin folder.